The office manager at an architecture studio is asked who belongs to the firm's Claude organization. Later a partner hands him an identifier from a spreadsheet and asks which colleague it refers to.

Two endpoints in the Claude API beta reference cover these questions. List Users returns the organization's members, which answers the first. Get User retrieves one member of the organization by user ID, which answers the second.

```
GET /v1/organizations/users
GET /v1/organizations/users/{user_id}
```

Both calls use `GET`, and the path decides which one runs. With nothing after `users`, the request lists the members. With a value in place of `{user_id}`, it retrieves that single member. He uses the first for the roster and puts the partner's identifier into the second.